Before an organization settles on a certificate authority (CA) and a server certificate for its Claude Enterprise MCP tunnel, the person handling certificates has two things to hold up against the tunnel's rules. The CA is one, and the server certificate is the other. A review that covers just one of them is incomplete. The rules for both go by the name certificate requirements.